**Q: I edited `.claude/my-plugin.local.md` in the middle of a session. Claude Code picks that up live, doesn't it?**

Not according to the plugin-settings skill in the plugin-dev plugin (anthropics/claude-plugins-official). The skill states that changes to a plugin's settings file require a Claude Code restart, and that "Hooks cannot be hot-swapped within a session." It asks plugin authors to document the procedure in the plugin README, as in its example:

```markdown
## Changing Settings

After editing `.claude/my-plugin.local.md`:
1. Save the file
2. Exit Claude Code
3. Restart: `claude` or `cc`
4. New settings will be loaded
```

Save your edit, exit, and start Claude Code again with either command.